**Sprint ticket: clear restricted Claude API calls from the data-prep sandbox**

**Product:** Claude Managed Agents (beta), cloud sandbox with `limited` networking and `api.anthropic.com` reachable

**Due:** before December 14, 2026

**Background**

The Claude API rejects some calls that come from limited sandboxes. Many of them are still accepted until the date above, which gives us a window to relocate ours.

**In scope**

- [ ] The self-hosted worker that currently runs inside the sandbox
- [ ] The helper script that redeems a fallback credit
- [ ] The batch script that uses a token from the analytics team's separate Claude organization

All three are cases where the restrictions matter. The work for each one is to find the affected calls and move them out of the sandbox.

**Out of scope**

The agent's mounted memory store needs no change. The memory store restrictions cover Claude API calls only, so a store mounted in the sandbox keeps working. If the search finds an API call that changes or deletes a store, add it to the list above.

**Constraint**

Leave our own credentials out of the batch script. Replacing another organization's key with an API key or access token from the organization that runs the session is what Anthropic warns against, so it does not close that item.

**Acceptance criteria**

1. Each in-scope call now runs outside the sandbox.
2. No item is closed on the grounds that it still succeeds. Some errors reach sandboxes in stages, so a passing run does not show that a call may stay.